`tracer.startActiveSpan` wraps an Anthropic TypeScript SDK call in an application's own OpenTelemetry span. The tracer comes from `trace.getTracer("my-service")` in `@opentelemetry/api`. The method takes a span name and an async callback; the SDK call goes in a `try` block and `span.end()` goes in `finally`. Here the wrapped call is the beta method `client.beta.sessions.events.send`, sending a user message to an existing `session`.

```typescript
import { trace } from "@opentelemetry/api";

const tracer = trace.getTracer("my-service");

await tracer.startActiveSpan("summarize_issues", async (span) => {
  try {
    await client.beta.sessions.events.send(session.id, {
      events: [{ type: "user.message", content: [{ type: "text", text: "Summarize the open issues" }] }],
    });
  } finally {
    span.end();
  }
});
```